Nadia, a platform engineer at an energy cooperative, configured access for every agent in her company at once. The console's test still fails, reporting that her endpoint rejects everything.

Her Claude Tag gateway sample (anthropics/claude-tag-wif-gateway-sample) is missing an entry for the control subject, the reserved test agent that the connection check uses. She needs an exact entry for it under `principals` in `config.yaml`, with:

```yaml
allowed_services: []
```

The empty list lets the control token map to a principal without reaching any service. Without the entry, the control token gets 403 and the check reports that the gateway rejects everything. Her `organization_principals` entry does not cover it, because an organization entry never matches the reserved control agent, so the exact pin is still required. She copies the value from **Control subject** in the **Connect a gateway** dialog.